**`predecessor_missing` / `predecessor_reordered`: serializer and parser suspects**

`predecessor_missing` and `predecessor_reordered` can trace back to plumbing code. These chain-check kinds of the Claude API's preserved thinking mean a `thinking` block vanished from the middle or changed position. Four suspects are worth checking:

- a filter on `type == "thinking"`
- a serializer that discards block types it does not know
- a serializer that skips empty `thinking` blocks
- a hand-rolled stream parser that loses the `signature_delta`

A related bug looks different: a serializer that keeps the block but omits its empty `thinking` field produces a 400 instead.